A release manager at a games studio is writing the change ticket for next week, when the team's Claude apps gateway starts sending model traffic to Claude Models on Google Cloud (Anthropic managed), the Anthropic-operated Claude API reached through a Google Cloud project. He needs to know what has to be done before anyone edits `gateway.yaml`.

Three steps come ahead of adding the `anthropicGoogleCloud` upstream, the entry that routes inference to this service:

1. Upgrade the gateway replicas to Claude Code v2.1.307 or later.
2. Set up the Claude Models on Google Cloud (Anthropic managed) service in a Google Cloud project.
3. Grant `roles/claude.user` on that project to the identity that the gateway's Google credentials resolve to.

For the third step he checks which identity the gateway authenticates as: the one behind Application Default Credentials with `auth: {}`, or the service account in the key file named by `service_account_json`.